`user_config` is the block of an MCPB v0.4 manifest that defines install-time settings for the bundled local MCP server. Every entry requires three properties. `type` is `"string"`, `"number"`, `"boolean"`, `"directory"` or `"file"`, `title` is the form label, and `description` is the help text shown under the input.

```json
"user_config": {
  "rootDir": {
    "type": "directory",
    "title": "Root directory",
    "description": "Directory to expose to the server."
  }
}
```